**Q: Curious about something. When a user sends a follow-up, does Claude's previous reply count as a cache read or a cache write?**

It counts as a write. Consider the four-breakpoint prompt caching pattern on the Messages API, with `cache_control` on the tools, the instructions, the RAG documents and the final user message. Suppose the follow-up adds only a new user message and you move the fourth breakpoint onto it.

`cache_creation_input_tokens` then holds just the new conversation segment, made up of the previous assistant turn and the new user message. `cache_read_input_tokens` holds everything cached before: tools, instructions, RAG documents and the previous conversation. `input_tokens` remains near 0. These figures assume the request arrives within the cache lifetime and that no earlier content was changed.